**Database migration agent on the Claude API. A wrong result is expensive, tokens aren't the concern. Which setting?**

Use `max` for the effort parameter, which goes inside `output_config` in the request:

```json
{
  "output_config": {"effort": "max"}
}
```

Effort controls the tradeoff between thoroughness and token efficiency, and `max` is the value for cases where correctness matters more than cost. Your migration agent fits that description. Verify that the model you call supports the parameter and this level.

For agents with a different priority, `medium` is often a favorable balance. Lower effort brings fewer, more consolidated tool calls, less preamble, and terser confirmations.